**Q: I added our AWS KMS key on Claude Platform and never saw the "I read the docs" checkbox a friend on Enterprise mentioned. Did I skip it?**

You haven't reached it yet. Both products make you tick a checkbox confirming that you have read the customer-managed encryption keys (CMEK) documentation, but they ask at different moments.

Claude Enterprise puts it in the **Add key** dialog, before you click **Continue**. Claude Platform holds it until you attach the key to a workspace: you select the key under **Encryption key**, click **Save**, tick the checkbox, and click **Confirm**.

In each case it comes before the step that can't be undone, which is adding the key on Claude Enterprise and attaching it on Claude Platform.